**Q: When I split long documents into chunks, each chunk loses track of what the document is about. I've been pasting titles onto every chunk by hand. Is there a better way?**

Voyage AI's contextualized chunk embedding models address that problem. They produce a vector at the chunk level, and those vectors capture the context of the full document without manual metadata augmentation such as the titles you've been adding.

Two models are available. `voyage-context-4` is optimized for general-purpose and multilingual retrieval quality, and `voyage-context-3` is its previous generation. Both default to 1024 dimensions and also support 256, 512, and 2048.

Call them with `contextualized_embed()` instead of `embed()`. Their 120,000-token limit applies when `enable_auto_chunking` is `true`; without it, all inputs together are capped at 32,000 tokens.